Homeowners using a kitchen-renovation planner keep one conversation open for weeks, weighing layouts and budgets. Those threads ran on `claude-opus-4-8` with thinking turned on. The developer wants to upgrade and had planned to pin old threads to the old model, fearing the earlier reasoning would be lost.

Pinning isn't needed for that reason. Claude Fable 5.2 reads the thinking blocks from earlier Claude Opus 4.8 turns. Thinking blocks are the content blocks of type `thinking` that carry a model's reasoning in a Messages API response. A thread that moves onto `claude-fable-5-2` partway through keeps that reasoning.

To make the switch, the developer changes the model ID and passes the `thinking` blocks back unchanged on every turn, empty ones included. If the planner builds the `messages` array itself, it should keep the history append-only, because editing earlier turns invalidates thinking blocks on Claude Fable 5.2.